Plugin auto-update in Claude Code runs in the background after startup, and it covers the marketplaces that have it turned on. A marketplace is a catalog of plugins that Claude Code fetches from a git repository, a URL, or a local path. Administrators can set the update policy at three levels: for an individual marketplace, for the whole fleet of machines, or for each user group by way of release channels.